**Must I confirm every `AgentToolUse` and `AgentMcpToolUse` event? My draft Rust client for Managed Agents replies to all of them.**

Only the paused ones. For these two events in Claude Managed Agents (beta), act when `evaluated_permission` is `Some(Ask)` and send `user_tool_confirmation` with `Allow` or `Deny`. MCP calls also include `mcp_server_name`, so pass a combined name to your check. Below, `approve` is your own function (a person or a rule; deny when unattended), and `send` posts one event to the session.

```rust
use anthropic::types::beta::sessions::events::{
    BetaManagedAgentsAgentEvaluatedPermission as Permission,
    BetaManagedAgentsEventParams as UserEvent,
    BetaManagedAgentsStreamSessionEvents as Event,
    BetaManagedAgentsUserToolConfirmationResult as Decision,
};

match event {
    Event::AgentToolUse(call) if call.evaluated_permission == Some(Permission::Ask) => {
        let d = if approve(&call.name, &call.input) { Decision::Allow } else { Decision::Deny };
        send(UserEvent::user_tool_confirmation(&call.id, d)).await?;
    }
    Event::AgentMcpToolUse(call) if call.evaluated_permission == Some(Permission::Ask) => {
        let name = format!("{}/{}", call.mcp_server_name, call.name);
        let d = if approve(&name, &call.input) { Decision::Allow } else { Decision::Deny };
        send(UserEvent::user_tool_confirmation(&call.id, d)).await?;
    }
    _ => {}
}
```